**`dpkg-reconfigure claude-desktop` and unattended upgrades on Linux**

`sudo dpkg-reconfigure claude-desktop` makes the standard Claude Desktop package write its own repository entry and its setting for unattended upgrades, which the offline package for third-party (3P) deployments turns off. After switching to the standard package, remove the `CLAUDE_DESKTOP_ADD_REPO` line from `/etc/default/claude-desktop` if you set one. Then delete the repository entry that you added and reconfigure:

```bash
sudo rm -f /etc/apt/sources.list.d/claude-desktop.list /etc/apt/sources.list.d/claude-desktop.sources /etc/apt/sources.list.d/claude-desktop-updates.sources && sudo dpkg-reconfigure claude-desktop
```

Finally, check that `/etc/apt/apt.conf.d/50claude-desktop` exists.